"Give it full internet, in case it needs something later," says the product manager of a secondhand-bicycle forum. The agent in question reads members' posts and runs scripts that fetch part specifications from two manufacturer sites.

Members' posts are untrusted content, and a prompt injection can make an agent send data to any address that its sandbox can reach. For self-hosted Claude Managed Agents on Kubernetes, the right `egress.mode` in `cma-values.yaml` is the narrowest one in which the agent's commands still work:

| What commands need | `egress.mode` |
| --- | --- |
| No network | `closed`, the default |
| Only certain hosts | `gateway` |
| The whole internet | `publicInternet` |

`publicInternet` is only for agents that handle neither sensitive data nor untrusted content, which rules it out here. Two known sites make this a `gateway` case, with only those two hosts listed.